How much of a SPIFFE ID should a Workload Identity Federation rule spell out? All of it, where possible. Idira Secure Workload Access (SWA) assigns each workload a SPIFFE ID, such as `spiffe://prod.example.com/k8s-nodegroup/ns/my-namespace/sa/my-service-account`, and matching the whole value keeps the rule narrow, so fewer workloads can obtain Claude API access tokens through it. A `*` belongs in the pattern only when a portion of the ID changes. The rule field that carries this value is `subject_prefix`, under `match`.